**Calling a Claude API path that has no Ruby SDK method**

*There's an endpoint I need that the Anthropic Ruby gem has no method for. Do I drop down to raw `net/http` and redo auth and retry logic myself?*

You don't have to. The client in the Anthropic Ruby SDK has a general `request` method for undocumented endpoints, and calls made through it keep benefits such as authentication and retries. Give it the HTTP method, the path, and the query, headers and body:

```ruby
anthropic = Anthropic::Client.new
response = anthropic.request(
  method: :post,
  path: '/undocumented/endpoint',
  query: {"dog": "woof"},
  headers: {"useful-header": "interesting-value"},
  body: {"hello": "world"}
)
```

If the endpoint already has a method and you only need an additional parameter, use `extra_query`, `extra_body` or `extra_headers` under `request_options:` instead.